**Q: I supervise a law school clinic and worry about students outsourcing their thinking. My understanding is that the legal-clinic memo skill won't reach conclusions for them. Is that right?**

Yes. The `memo` skill in the legal-clinic plugin of Anthropic's anthropics/claude-for-legal repository states its guiding principle this way: "The analysis is the student's. This skill structures; it doesn't conclude." It describes the case analysis memo as the place where the student's thinking lives. The skill's job is to provide the IRAC scaffolding (Issue, Rule, Application, Conclusion) and flag research gaps, and the student fills in the analysis. It also instructs Claude to put a prominent "the analysis is yours" label on the output.